**We just configured a secret manager for our self-hosted Claude Managed Agents server. That means all our vault credential secrets have moved out of the database now, right?**

No, only new ones are affected. After you configure a secret manager, the server puts the secret of each vault credential created from then on into the secret manager instead of the database. Secrets that the server stored before the change remain in the database.

Your deployment can therefore hold secrets in two places: the database for credentials that predate the secret manager, and the secret manager for credentials added afterward. Account for both when you list where secrets live.